**Why does the assistant say "please" and hesitate?**

A retired librarian who uses an AI model to draft letters for her neighborhood association told her son that it seemed to have "grown a conscience," since it was always courteous and sometimes cautious. She wanted to know where that personality came from.

Claude Academy's course on AI capabilities and limitations answers this in its lesson "How AI Gets Its Character." An AI model's politeness, helpfulness and caution are not emergent magic. They are trained in, one layer after another. Pretraining comes first and fine-tuning follows, and each stage leaves specific, predictable fingerprints, meaning recognizable habits in how the system interacts with the person using it. For the librarian, this means that the manners she noticed can be traced to training, and that she can learn which habits to expect in her letters.